Two developers share the work on a podcast transcription-cleanup tool that calls Claude. One codes in Claude Code and gets current API guidance without setting anything up. Her colleague uses a different environment and wants the same help.

What the first developer has is the `claude-api` skill, an Agent Skill with up-to-date reference material for the Messages API and Claude Managed Agents (beta). It ships bundled with Claude Code and requires no installation there.

The colleague can get the skill from the open-source Anthropic skills repository at github.com/anthropics/skills. It installs in any environment that supports Agent Skills, so that support is the thing to confirm first. The `npx` install command is:

```bash
npx skills add https://github.com/anthropics/skills --skill claude-api
```

Once it is installed, typing `/claude-api` invokes it. Some subcommands, such as `managed-agents-secure`, belong to the version bundled with Claude Code.